**Q: I assumed the Sanity connector in Claude only works on projects I've already built in Sanity. I'd have to create the project and schema myself first, right?**

No, that assumption is mistaken. According to its Claude marketplace listing, the Sanity connector lets you "set up entirely new projects – schemas, content, and configuration – just by chatting with Claude." Building from scratch is presented there as a second use alongside working on existing content, such as audits and document updates. Several of the connector's tools point the same way: the list includes `create_project`, `create_dataset`, `deploy_schema`, `create_documents_from_json`, `create_documents_from_markdown` and `add_cors_origin`.